**Preparing to write operations and statistics content**

Drafting Sections 8-11 of a protocol starts with understanding what is already decided: study design, endpoints, population and the Schedule of Activities. For that, Claude reads `waypoints/02_protocol_foundation.md` and `waypoints/03_protocol_intervention.md`, together with the matching part of the selected protocol template. The writing is to favor comprehensive over brief and specific over generic content. These preparations are set out in Step 4 of the clinical-trial-protocol skill in anthropics/healthcare on GitHub.